Say a nightly report job calls the Claude API once and deserves extra persistence, while the rest of the Go program should keep the client's retry count. Building a second client isn't required. The Anthropic Go SDK accepts a per-request override as an argument following the params, so the report call alone can pass `option.WithMaxRetries()` with a higher number.

```go
params := anthropic.MessageNewParams{
	MaxTokens: 1024,
	Messages: []anthropic.MessageParam{
		anthropic.NewUserMessage(anthropic.NewTextBlock("Write the nightly report.")),
	},
	Model: anthropic.ModelClaudeOpus5_6,
}
message, err := client.Messages.New(context.TODO(), params, option.WithMaxRetries(5))
```